# Design note: risks and upkeep of a per-user OpenSSH client in Claude Desktop

Claude Desktop 4.4212.0 or later on Windows accepts an `sshClientPath` that starts with `%LOCALAPPDATA%\`, so that an OpenSSH client in each user's own folder makes SSH remote session connections. It suits single-user devices only.

## What Claude Desktop checks

Among its conditions, two concern the running system. The app follows every link and junction in the path, and the result must be a file in `AppData\Local` under the profile folder of the signed-in user. The app must also be running without administrator rights. If either check fails, the client doesn't make the connection.

## What it leaves to you

Folder permissions aren't part of the check. Claude Desktop looks at the client's location, not at who may write there, so the administrator has to keep other users from writing to that folder.

## What remains exposed

The user, or any program that runs as the user, can overwrite the client and the files it loads. That lets the user bypass both `sshClientPath` and `sshHostAllowlist`. A replacement client is in a position to see SSH passwords, saved passwords among them, key passphrases, and the whole of the session's traffic in both directions. For this reason, install under Program Files whenever your packaging permits it.

## Upkeep

A running app can go on using the previous client after the path is changed or removed, so have users quit and reopen Claude Desktop. When the folder name carries a version number, every upgrade changes the path. Update it in machine policy (`HKLM\SOFTWARE\Policies\Claude`) and in the bootstrap server's response at the same time.